`X-Amzn-Bedrock-ProjectIdentifier` is the header that carries an end customer's project ID when a platform sends Enterprise Frontier Safeguards (EFS) requests to Amazon Bedrock with the Anthropic SDK. The SDK's `bedrock-runtime` client calls `InvokeModel`, which reads the project from this header. The SDK's workspace ID argument doesn't name the project. Install the latest SDK version and its Bedrock package first. In Python:

```python
from anthropic import AnthropicBedrock

client = AnthropicBedrock(aws_region="us-east-1")

message = client.messages.create(
    model="us.anthropic.claude-fable-5-2",
    max_tokens=128,
    messages=[{"role": "user", "content": "Hello"}],
    user_profile_id="uprof_011CZkZCu8hGbp5mYRQgUmz9",
    extra_headers={"X-Amzn-Bedrock-ProjectIdentifier": "proj_abc123def456"},
)

print(message.content)
```